**HR attributes in the Navan plugin for Claude**

HR attributes are the subject of exactly two tools among those listed for the Navan plugin in the Claude marketplace. One is named for getting the attributes, `company___user_getHrAttributes`, and the other for getting their values, `company___user_getHrAttributeValues`. The pair shares the prefix `company___user_`, which sets it apart from the plugin's expense tools for admins, managers and users, whose names start with `expense___admin_`, `expense___manager_` or `expense___user_`.